One hour is how long a pairing code lasts before it expires in the plugin that bridges Claude Code to iMessage on macOS. For running unattended, there is a static mode in which access gets locked down at boot, and paths in the config directory are blocked when files are sent. These safeguards belong to the iMessage plugin for Claude Code, whose marketplace listing describes security as a core principle of its design.